A graduate student in ecology likes to know what his software does in the background. Before adding a memory plugin to Claude, he asks at which moments in a conversation parts of it run.

For the CoSens plugin, the Claude marketplace listing shows five hooks, components that each run at a particular event. `SessionStart` runs when a session starts. `UserPromptSubmit` runs when a prompt is submitted, such as his question about a field dataset. `PreToolUse` runs before a tool call. `Stop` runs when Claude finishes responding. `PreCompact` runs before a conversation is compacted. Those five events are the answer to his question. The hooks come with the rest of CoSens, which also includes the Cosens connector to `rsi.cosens.ai` and four skills: document, recall, remember and workflow.